**Three ways a next request can strand a server tool**

A server tool in the Claude API may be left waiting to run between requests, and the next request can get in its way. It might omit the tool's definition, which is checked first and repaired by sending the earlier `tools` array again, along with `mcp_servers` for MCP tools. Failing that, look at the prior `stop_reason`. After `tool_use`, the user message should carry `tool_result` blocks alone. After `pause_turn`, the added user message has to go. Stop at the first case that fits. All three mistakes are reported as `was found without a corresponding ... block`.